Whether to write a tool-calling loop by hand in Java depends on one question: does the application need custom control over how its tools are executed? If it does, the developer writes the code that runs each tool Claude requests and returns the results. If it doesn't, the Anthropic Java SDK can do both jobs, executing the tools and passing their output back. The SDK feature for this is called the tool runner.